**Computing `ui.domain` for Claude with Node**

`ui.domain` sets the sandbox origin that an MCP App, an MCP server's interactive UI, is served from. This Node command prints the value in Claude's format. Replace `https://example.com/mcp` with your server URL before running it:

```shell
node -e 'const yourServerUrl = "https://example.com/mcp"; console.log(require("crypto").createHash("sha256").update(yourServerUrl).digest("hex").slice(0,32) + ".claudemcpcontent.com")'
```

Left unchanged, it prints `c3d80a4ed901ee05b21755a88273b4a4.claudemcpcontent.com`. The output follows Claude's format only, because each host defines its own.